**Choosing between spiffe-helper and fetching in code for Idira SWA and the Claude API: what's the trade-off? Our services span several languages.**

Idira Secure Workload Access (SWA) issues your workload a JWT-SVID, a short-lived JWT carrying its SPIFFE ID, and Workload Identity Federation exchanges it for an Anthropic access token. The Anthropic SDK can receive that JWT-SVID by either of two routes. With the first, spiffe-helper keeps a current token in a file and the SDK reads the file. With the second, you pass the SDK a token provider, a function that fetches the JWT-SVID from the SWA Agent.

Pick the provider when you want the JWT-SVID kept in memory. It depends on a third-party SPIFFE library and isn't available in every language, so confirm support for each service first.